Customer-paid requests under Linked billing (beta, Claude API) are billed by Anthropic to the customer's Claude organization, not the developer's, and at the customer's own rates. How customers are charged is set out in the Linked Billing Beta Terms. Because the payer is marked on each request, a developer can bill part of one customer's usage to that customer and pay for the remainder. That split isn't available if Anthropic has limited the developer's organization to billing customers, since such an organization can't pay for requests itself.